**Designing an admin "let it finish" action for capped sessions**

*Our operators need a control for Claude Managed Agents sessions that stopped with `budget_reached`. I went through the event types looking for something like a resume event and found none. What should the control call?*

It should update the session's budget, because no event resumes a session paused at its cap. You have two choices. The first is to set the budget to a value above the list cost the session has consumed so far; amounts are in cents, so "500" means $5. The second is to remove the limit:

```json
"budget": null
```

With either, an accepted update resumes the paused work automatically. The `session.usage` event in the pause sequence shows the tracked list cost, which helps the operator pick a number.